**From 100,000 tokens to about 81,000**

In an illustrative three-request audit using a `bash` tool, the countdown reads about 95,000, then about 88,200, then about 81,000. The first drop of 5,000 is thinking and a tool call. The second, 6,800, adds 2,800 tokens of tool result to 4,000 of thinking and tool call. The third, 7,200, adds 1,200 tokens of tool result to a 6,000-token final report. The setting behind the countdown is `task_budget: {type: "tokens", total: 100000}` in `output_config`, an advisory allowance in beta on the Claude API for models including `claude-opus-5-6` (header `task-budgets-2026-03-13`).